A paralegal at a design studio is preparing a freelancer's agreement for her supervising attorney. She worries that a generic review will ignore how her team treats foreign governing law, and will miss whether ownership of the work actually transfers.

Both worries appear in the pre-delivery checklist of the ip-clause-review skill in Anthropic's claude-for-legal ip-legal plugin. One item requires that the practice profile was loaded and that the memo's jurisdiction note reflects what the profile contains. The practice profile is the team's file at `~/.claude/plugins/config/claude-for-legal/ip-legal/CLAUDE.md`, written by a cold-start interview. The jurisdiction note states the governing jurisdiction and whether the profile flags it as standard, escalate, or never.

A second item requires that the assignment gap, meaning a gap in the language assigning intellectual property, was checked first. That ordering applies to employment, consulting, SOW (statement of work), and work-for-hire agreements.